**Q: Updating an org API key on the Claude API: do I put the `sk-ant-...` secret in the URL to say which key I mean?**

No, the URL takes the key's ID. The beta Update API Key endpoint, `POST /v1/organizations/api_keys/{api_key_id}`, selects the key through the path parameter `api_key_id`, a string holding the ID of the API key. An ID looks like `apikey_01BcDeFgHjKmNpQrStUvWxYz`, and it is the value that appears in the `id` field of the `BetaAPIKey` object the endpoint returns. With that example ID, the full request URL would be:

```
https://api.anthropic.com/v1/organizations/api_keys/apikey_01BcDeFgHjKmNpQrStUvWxYz
```

The credential that authenticates the call travels separately, in the `Authorization: Bearer` header.